Building a ski-resort assistant in Go, Jonas needs to send Claude two kinds of input: a visitor's typed question, and later the output of his own lift-status function. He went hunting for a separate constructor for each.

Both travel as a user turn, and the Anthropic Go SDK creates one with `anthropic.NewUserMessage(...)`. Its arguments are content blocks, the individual pieces that make up a message to the Claude API. A question becomes a text block:

```go
messages := []anthropic.MessageParam{
	anthropic.NewUserMessage(anthropic.NewTextBlock("Which lifts are open?")),
}
```

Function output is gathered as tool result blocks in a `[]anthropic.ContentBlockParamUnion`, then spread into the same constructor with `...`:

```go
toolResults := []anthropic.ContentBlockParamUnion{}
toolResults = append(toolResults, anthropic.NewToolResultBlock(block.ID, string(b), false))
messages = append(messages, anthropic.NewUserMessage(toolResults...))
```

Here `block` is the tool-use block from Claude's response, and `b` holds the function's result as marshaled JSON.